Amara maintains a Terraform module for a retail chain. She is mapping every place that could be responsible for Claude being on or off in Slack, and she reaches the case where a parent channel is the origin. She guesses that its identifier has a field name of its own.

It does not. In the Anthropic Terraform provider's `anthropic_beta_claude_tag_slack_workspaces` data source (the provider is in public beta), `items.sources.enabled` names the settings level that `enabled`, whether Claude is on, comes from. Its `slack_parent_channel` level holds a read-only String called `slack_channel_id`. That value is the parent channel's identifier, and it starts with `slch_`.

```
items.sources.enabled.slack_parent_channel.slack_channel_id
```

The field name and prefix are the same as in the `slack_channel` level, so only the enclosing attribute tells her whether the identifier belongs to a channel or a parent channel.